**How does a lead agent in Claude Managed Agents know when a job is too big for a few subagents and should become a workflow run?**

Tell it in its `system` prompt. A workflow run, part of dynamic workflows in Claude Managed Agents (beta), handles work with many pieces better than a roster of spawned subagents. A code-review lead that normally uses three reviewers can be given this threshold:

```text
When the change touches more files than three reviewers can cover, start a workflow run that gives each file to a Concurrency reviewer instead.
```

List that reviewer under `workflows` in the lead's `multiagent_20261001` config. In Python, with `reviewer` returned by `client.beta.agents.create`:

```python
"workflows": {"type": "enabled",
              "predefined_agents": [reviewer.id],
              "inline_agents": {"type": "disabled"}}
```

Workflows are on by default for this config type, and the prompt line states which tasks should start a run.